Issuer mismatch and audience mismatch are two common reasons a Microsoft Entra token fails Workload Identity Federation with the Claude API. The first occurs when the `issuer_url` registered with Anthropic is not identical to the token's `iss` claim, which for v2.0 tokens is `https://login.microsoftonline.com/<TENANT_ID>/v2.0`. The second occurs when the federation rule's `audience` is not identical to the token's `aud` claim, which for v2.0 tokens is the client ID of the app registration representing the Claude API audience.